Sending "Hello, Claude" from Java involves an input object, a client method and an output object. The Anthropic Java SDK describes a request to the Claude API with an instance of a `Params` class, the matching client method sends it, and the SDK deserializes the response into an instance of a Java class. For the Messages endpoint, the input is a `MessageCreateParams`, the output is a `Message`, and the method between them is `client.messages().create(...)`:

```java
Message message = client.messages().create(
    MessageCreateParams.builder()
        .model(Model.CLAUDE_OPUS_5_6)
        .maxTokens(1024L)
        .addUserMessage("Hello, Claude")
        .build());
```